A bare UUID, with no `org_` in front of it, has to be handed to the person who builds the AWS KMS key for use with Claude Platform or Claude Enterprise. Claude Console users find it at platform.claude.com/settings/organization, while claude.ai users open **Organization settings** and go to **Organization and access**. This UUID is the Anthropic organization ID, and the key policy for customer-managed encryption keys (CMEK) needs it.